**I assumed everything in the /call Me plugin is hosted remotely, since it ends up ringing my phone. Nothing actually runs on my machine, right?**

That assumption is mistaken. The /call Me plugin in the Claude marketplace, which lets Claude call or text an iPhone or Android phone, includes a component named Callme, and its listing labels that component "Runs on your computer". Callme therefore runs on your own machine.

Other details in the listing point the same way. The plugin runs a local MCP server along with hooks and background monitors, and it keeps its files in `~/.aiphone`. It does reach outside your computer: according to the listing, it contacts only callmemcp.com.